Spotify has a few very large monorepos, single repositories holding a great deal of code, and is gradually moving towards them, Niklas Gustavsson said in his Office Hours interview with Boris Cherny. Thousands of small separate repositories, which he called polyrepos, still remained. Most of his work happens in the monorepos, where he usually has a few Claude sessions and terminals going. When he needs to dip into a polyrepo, he opens a more temporary Claude session.